**I redirected the output of `cma-server-admin mint-key` and got the key, but no ID or expiry date. Where did they go? Self-hosted Claude Managed Agents.**

They went to standard error. `mint-key` creates a new key for an existing environment and prints it, and it writes the key's ID and expiry on standard error:

```bash
echo "$ANTHROPIC_API_KEY" | ./cma-server-admin mint-key \
  -base-url http://127.0.0.1:8400 -env env_01595EKxaaTTGwwY3kyXdtbs -key-file -
```

Here `-env` is the environment's ID, `ANTHROPIC_API_KEY` holds the server API key, and the local address needs the port-forward running.

Minting doesn't move your workers. For each process that polls, set the new key as `ANTHROPIC_ENVIRONMENT_KEY` and restart the process. Leave the old key unrevoked until no worker uses it.